**Deleting a classic project with attached chats through the Compliance API**

`DELETE /v1/compliance/apps/projects/{project_id}` in the Claude Compliance API returns 409 Conflict for a classic project (one whose `is_coordinated` is `false`) that still has chats attached. Clear it in three steps: list the project's chats, delete each one, and retry the project delete.

```text
GET /v1/compliance/apps/chats?user_ids[]={user_id}&project_ids[]={project_id}
DELETE /v1/compliance/apps/chats/{claude_chat_id}
DELETE /v1/compliance/apps/projects/{project_id}
```

The second request is sent once for every chat that the first request returns.